Marisol works on a Windows laptop without Git Bash. She wants a reminder to appear before each Bash tool call in Claude Code, so her `PreToolUse` hook (a command that runs automatically before a tool call) holds nothing but a quoted line of JSON. The call gets blocked instead, and the error says `PowerShell started no program`.

That message means the hook ran in PowerShell, which prints a `command` made only of quoted strings instead of running it. The same thing happens to a quoted path such as `"command": "\"C:\\Tools\\guard.exe\""`, which gets printed and never launched.

Printing is what Marisol intended, so she only needs to set `"shell": "powershell"`. The hook then exits 0.

```json
{
  "type": "command",
  "shell": "powershell",
  "command": "'{\"systemMessage\": \"Check which branch you are on\"}'"
}
```